**What an idle event means in Claude Managed Agents**

A Claude Managed Agents session reports its progress over a server-sent events (SSE) stream, and one of the events a client sees is `session.status_idle`. The name suggests that the agent has finished, but an idle session is often only pausing. It can go idle between parallel tool executions, while it waits for the client to send a `user.tool_confirmation`, or while it waits for a `user.custom_tool_result`. A client that leaves its event loop on every idle event will therefore walk away from work in progress.

The idle event carries a `stop_reason`, and its `type` field says why the session stopped. Four values occur:

- `requires_action`: the agent needs an event from the client, such as a tool confirmation or a custom tool result. The client supplies it and goes on reading.
- `end_turn`: the agent completed normally.
- `retries_exhausted`: a terminal failure.
- `budget_reached`: the session reached its spend cap and paused.

These values give the exit rule, called the idle-break gate: leave the loop on `session.status_terminated`, or on an idle event whose stop reason is anything other than `requires_action`. In the TypeScript SDK, where the session calls live under `client.beta.sessions`, the gate looks like this:

```ts
const stream = await client.beta.sessions.events.stream(session.id)

for await (const event of stream) {
  handle(event)
  if (event.type === 'session.status_terminated') break
  if (event.type === 'session.status_idle') {
    if (event.stop_reason.type === 'requires_action') continue
    break
  }
}
```

Here `handle` is the application's own function. It runs before the exit checks, so it sees every event, including the one that ends the loop.